**The "haiku" model option for listeners**

`"haiku"` is one of three values shown for the `model` field of `context.callAgent()`, alongside `"sonnet"` and `"opus"`, in the email-agent demo of Anthropic's claude-agent-sdk-demos repository. The demo's listener-creator skill recommends it for fast AI classification inside email listeners, and the skill states that such a call typically takes under 1 second.

```typescript
const result = await context.callAgent<ResultType>({
  prompt: "Your prompt with email content",
  schema: {
    type: "object",
    properties: { field: { type: "string" } },
    required: ["field"]
  },
  model: "haiku"
});
```